**`auto`: a call-by-call permission policy for Claude Managed Agents**

`auto` moves the decision about each tool call from a fixed rule to the server. In Claude Managed Agents, the server examines the input of the call alongside everything the session contains up to that moment, and then assigns exactly one outcome: the call runs, it is denied, or it pauses for the client's approval. Both the input and the session content change over time, so a `bash` call early in a session and another `bash` call later on can receive different outcomes.